On her team's Linux servers, Oksana has a script that prepares a separate working folder for each new piece of work. Developers connect over SSH from Claude Desktop's Code tab, and she wanted new sessions to land in the folder that the script makes. The team runs a third-party (3P) deployment on Vertex AI.

Claude Desktop v18.57950.1 (2026-12-08) added support for `WorktreeCreate` hooks on Linux SSH hosts. With Worktree on, a new session works in the hook's folder. The support is on for Bedrock, Vertex AI, Foundry and most gateways without the Admin Console, so administrators were told to check their hosts' hooks. Oksana should review any `WorktreeCreate` hooks already on her servers, since sessions would start using them. To turn the support off, she adds `EnterWorktree` to `disabledBuiltinTools`.